**`grade` in desk_agent**

`grade` is the grading function of `desk_agent`, the auto-claims eval behind the Claude Cookbooks latency cookbook.

```python
grade(item, recorded)
```

It takes the first recorder call, meaning the tool call with which the assistant finishes a task, given as `{"name": ..., "args": ...}` or `None`. After harmless differences of form are removed, it checks that call against the task's key. The function returns `correct` along with diagnostic keys such as `ids_missed` and `amount_ok`. A task with no recorder call, or with the wrong recorder, is wrong.